From the phase 2 estimate to the final outputs, a trial simulation in the Clinical Trial Forecast skill (anthropics/life-sciences) is documented link by link. Epistemic draws come first: that estimate with its sampling error, winner's-curse/shrinkage, retention or attenuation from phase 2 to 3, the control-arm rate, co-primary translation and correlation, a between-trial shock and population/regimen penalties. The realised trial follows (arm sizes, responders, dropout/imputation, the co-primary joint draw), then the analysis (test, alpha, multiplicity, success rule), program-level combination and operational failure modes. The `sim_finalize` prompt has Claude capture this chain in `flow.json`.